**Q: We hit `tool_use_limit_reached_error` in a Managed Agents session, yet hardly any tools actually ran. How can a tool limit be reached that way?**

Two different limits produce this `session.error` type in the beta Managed Agents API, and only one counts tool-use rounds. The second counts model responses in a row that each request a single tool call but are cut off by the model's output limit or context limit before the call is complete. None of those truncated calls runs, so a turn can stop at this limit with little tool activity to show for it.

To confirm which case you hit, check the error's `message` field, which states the limit that applied. Either way, the turn stopped at a limit and not because a request failed.